**`configs` as a description of your executor**

`configs` lets one `browser_toolset_20260801` entry on the Claude API add optional members and withhold default ones, mirroring what your executor (the code that runs browser calls) implements:

```json
{
  "type": "browser_toolset_20260801",
  "configs": {
    "read_console": { "enabled": true },
    "left_mouse_down": { "enabled": false },
    "left_mouse_up": { "enabled": false },
    "hold_key": { "enabled": false }
  }
}
```

Disabled members vanish from the definition sent to Claude. That is no guarantee against a call naming one, so the executor must answer any such call with an error result.